**Q: Claude API, project tag values: sorted newest first?**

No. The beta List Project Tag Values endpoint orders a tag key's values by their lower-case form:

```
GET /v1/organizations/apps/project_tag_keys/{project_tag_key_id}/values
```

Each project tag key has a list of values, and this call returns the values on the list for the key identified by `{project_tag_key_id}`. Since the lower-case form is what gets compared, a capitalized value sorts according to its lower-case spelling. Newest-first ordering belongs to a different endpoint in the same Apps section of the organization reference: List Project Tag Keys, at `GET /v1/organizations/apps/project_tag_keys`, which lists the keys themselves.